# Briefing: `code-reviewer` in the Feature Development Plugin

**What it is.** `code-reviewer` is the review agent in Anthropic's Feature Development Plugin, whose `/feature-dev` command runs a 7-phase workflow for building features. The agent looks for bugs, code quality issues and departures from project conventions, including compliance with the project guidelines in CLAUDE.md.

**How the workflow uses it.** Phase 6, called Quality Review, sets out to ensure that code is simple, DRY, elegant and functionally correct. To do this it runs 3 `code-reviewer` agents in parallel and gives each its own assignment:

- The Bugs/Correctness reviewer checks functional correctness and logic errors.
- The Conventions/Abstractions reviewer checks project standards and patterns.
- The Simplicity/DRY/Elegance reviewer checks code quality and maintainability.

**What it reports.** The plugin's README gives two sets of confidence figures. Among the agent's focus areas, it describes confidence-based filtering that "only reports high-confidence issues ≥80". In the list of outputs, it names critical issues at confidence 75-100 and important issues at confidence 50-74. Those output ranges extend below the threshold of 80, and the README states both without reconciling them. The remaining outputs are specific fixes with file:line references and references to project guidelines.

**What the plugin advises.** One of its five best practices is "Don't skip code review", on the grounds that Phase 6 catches issues before they reach production. The other four are to use the full workflow for complex features, answer Phase 3's clarifying questions thoughtfully, choose the Phase 4 architecture deliberately, and read the key files that Phase 2 identifies.